**Can the MCP File Uploads Working Group change the spec on its own authority?**

No. Within its scope, the Model Context Protocol (MCP) File Uploads Working Group settles technical design by working group consensus, but specification changes need more than that. An additive change requires working group consensus and then Core Maintainer approval. A breaking or fundamental change goes through those same two steps and also needs wider review. Expanding the group's scope requires Core Maintainer approval too. The working group leads act autonomously on meeting logistics, proposal prioritization, and triage and closure of in-scope SEPs, the last with documented rationale.